**`prefix_mismatch_behavior` picks the outcome of a failed prefix check**

`thinking.block_binding.prefix_mismatch_behavior` tells the Claude API what to do with a thinking block whose preceding content has changed since it was produced. It needs the `thinking-binding-controls-2026-08-01` beta header and a model with preserved thinking, such as `claude-opus-5-6`.

```json
{
  "thinking": {
    "type": "adaptive",
    "block_binding": {
      "prefix_mismatch_behavior": "drop_block"
    }
  }
}
```

Given a deliberate change, like a system prompt added on the third request, `"drop_block"` yields a response whose `input_transformations` array holds `thinking_dropped` entries. Put `"error"` in its place and that request returns the 400 error "The block is bound to a different conversation".